**`AgentOutput` and its `status` field**

`AgentOutput` is the TypeScript Agent SDK type for what the `Agent` tool returns: the result from a subagent. It is a union of three object shapes, discriminated on `status`. The value `"completed"` marks a finished task, `"async_launched"` marks a background task, and `"remote_launched"` marks a task that Claude Code dispatched to a cloud session.

```typescript
import type { AgentOutput } from "@anthropic-ai/claude-agent-sdk/sdk-tools";

function idOf(out: AgentOutput): string {
  switch (out.status) {
    case "completed":
    case "async_launched":
      return out.agentId;
    case "remote_launched":
      return out.taskId;
  }
}
```